**Updating before people pick Claude Sonnet 5.6 on a third-party deployment**

An administrator who wants people on a third-party deployment of Claude Desktop to use Claude Sonnet 5.6 should handle things in a set order: first update the app, then let people choose the model. The version to reach is v19.39161.7 (2026-12-21), the one that Sonnet 5.6 works best with on such deployments. That December release was also where Claude Desktop gained support for Claude Opus 5.6.